**Two workloads, only one worth it**

A marketing technologist has two jobs running on Claude through Amazon Bedrock and wants both to cost less. One job sends unrelated product blurbs for rewriting, each with entirely different text. The other is a copywriting chat that resends a long brand guide on every turn.

Prompt caching, which stores Claude's work on an input so later requests can reuse it, is only useful when an application repeatedly sends the same content. The blurb job has no repeated content, so there is nothing to reuse. The chat qualifies: its first request writes the work on the brand guide to the cache, and follow-ups can read it during the cache's 5-minute life.

The condition sounds narrow, but repeated content occurs extremely frequently in real applications, so each workload deserves a check for text that appears in request after request.